**Tool search tool: data retention**

On data retention, Claude Platform's tool search tool is classed as eligible for zero data retention (ZDR), although restrictions apply to Covered Models. It is a server-side tool run by Anthropic. For each call, the tool definitions contained in the request are searched in memory, and nothing is stored after the response. The tool's purpose is to let Claude find and load only the definitions it needs.